**Sending Claude an image when all you have is a link**

Having just a web address for a JPEG does not prevent sending it to the Claude API. The approach in the Claude Cookbook's March 3, 2024 Python tutorial is to download the picture first, convert its bytes to base64 text, and build the image block exactly as for a file on disk. The `httpx` library handles the download, with `follow_redirects=True` passed to `httpx.get` and the link stored in `IMAGE_URL`.

```python
import base64
import httpx

image_response = httpx.get(IMAGE_URL, follow_redirects=True)
image_response.raise_for_status()
IMAGE_DATA = base64.b64encode(image_response.content).decode("utf-8")

image_block = {
    "type": "image",
    "source": {"type": "base64", "media_type": "image/jpeg", "data": IMAGE_DATA},
}
```